Moving a Claude browser or desktop agent off the Claude API means creating a different client. Python code that calls the Claude API starts with `client = Anthropic()`, and on another supported platform you create that platform's own SDK client instead. The destinations available are Microsoft Foundry, Amazon Bedrock, Claude Platform on AWS, and Claude Models on Google Cloud in either its Google managed or Anthropic managed form. On all of them, as on the Claude API, the Python and TypeScript SDK browser and computer toolsets are in beta.